A retailer choosing its first AI projects has several aims to balance: showing that AI is useful across different functions, learning as much as possible, keeping risk to brand reputation and customer satisfaction low, and building momentum toward adoption across the whole enterprise. These selection criteria come from Step 2, "Launch a pilot," of Anthropic's Enterprise AI Transformation Guide for Retail, which also asks that pilots be aligned to both business objectives and customer experience priorities.